**Q: For a Zoom chatbot, only the client secret has to stay out of Git, right? The other values are just IDs.**

No, the list is longer than that. The deployment guide for Team Chat and Chatbot integrations in the partner-built Zoom plugin (part of Anthropic's knowledge-work-plugins repository on GitHub) treats four values as secrets that should be kept out of the repo:

- `ZOOM_CLIENT_ID`
- `ZOOM_CLIENT_SECRET`
- `ZOOM_BOT_JID`, which applies to chatbots
- `ZOOM_SECRET_TOKEN`, which is for chatbot verification

The client ID and the bot JID are therefore on the list alongside the client secret. Since you are building a chatbot, all four apply to you, and none of them should be committed with your code.